**An agent loses a file that was shared by URL**

An agent may carry on working without a PDF or image that reached its session through a `url` source, even one delivered earlier while URLs were permitted. Recovery takes a new message containing the file, because re-enabling URL access restores nothing that was dropped. This is how Claude Managed Agents responds when an organization admin disables **Allow images and PDFs by URL**, a Claude Console setting limited to Claude Models on Google Cloud (Anthropic managed), Claude Platform on AWS, and the Claude API.